Structured, traceable answers to complex research questions, drawn from the data a user holds in Benchling, are what a Claude user is offered by one connector in the Claude marketplace. Its listing asserts that general AI tools can't match the domain depth of those answers. The connector making this offer is Benchling's.